**New to this: some charts in Anthropic's Claude cost guide say "notional USD". Is that what Anthropic was actually billed?**

No, a chart with that label shows calculated costs and does not report invoices. In Anthropic's guide to optimizing for cost and intelligence on Claude Platform, "notional USD" means that each request's token counts were priced at the stated rates.

Here is a simple illustration with the Claude Sonnet 5 rates, which are $2 USD per million input tokens and $10 USD per million output tokens. A request with 10,000 input tokens and 1,000 output tokens is priced at $0.02 plus $0.01, for a notional cost of $0.03 USD. The rates are generally the list prices in effect when the benchmark ran, unless noted otherwise.